**Tolerated differences in a model-graded RAG evaluation**

Bullet points in place of prose, an added code example, or a dropped secondary detail usually did not cost an answer its passing grade. What did cost it was contradicting the reference, called the Correct Answer, or leaving out critical information. One answer about voyage-code-2 passed even though it skipped the model's results on general-purpose corpora. These grading tendencies belonged to Claude 3.5 Sonnet, acting as judge in the recorded end-to-end evaluation of the Claude Cookbook's RAG (retrieval augmented generation) guide of July 2, 2024.